`replacesBuiltinTools`, on a `managedMcpServers` entry in Claude Desktop on 3P, sends Claude's web fetch through a tool of that MCP server, and it comes with companion steps. Administrators should also list `WebFetch` in `disabledBuiltinTools` for older versions, for Claude Code outside the app, and for groups without this server. Rules and hooks are written on `WebFetch`. Beside a `domain:` deny or ask rule, the replacement tool must return `destination_url` in its structured content.

```json
"replacesBuiltinTools": { "WebFetch": "fetch_page" }
```